A data-analysis agent finishes exploring a spreadsheet and now needs a different set of tools for drawing up a report. It runs on a Claude model with preserved thinking, so earlier turns contain thinking blocks. The developer, using the SDK helper for message threads (Claude API beta, header `message-threads-2026-08-12`, which keeps a conversation on the server), plans to copy the thread with `thread.fork()` and change `tools` on the copy.

Forking is the wrong route here, because a fork keeps the thinking blocks. When you change `system` or `tools` on a model with preserved thinking, use the params instead. Take `thread.params` (the Python name), which holds the helper's fields and the full conversation, set the new `tools`, leave the thinking blocks out of the messages, and pass the result to the method that creates a helper. That starts a new thread.